**`thread.update()` versus `setMessagesParams()` on a resume**

`thread.update()` is needed in two cases when resuming a reply on a message thread (beta) in the Anthropic TypeScript SDK, with `resumption` enabled and the `resumption-2026-10-08` beta. A resume normally reuses the params of the call that stopped. The first case is going back to the thread's own value for a param. The second is after editing a value in place. A tool runner's `setMessagesParams()` doesn't count either one as a change, so it can't be used for them.